A scheduled routine in Claude Code is an automation built from a prompt and a cadence, which can be hourly, nightly or weekly; it runs on that schedule. Anthropic's example prompt reads: "Every night at 2am: pull the top bug from Linear, attempt a fix, and open a draft PR." When routines launched in research preview on April 14, 2026, tasks made with `/schedule` in the Claude Code CLI became scheduled routines.